Three things are involved in getting a website to load in an `<iframe>` inside an MCP App view in Claude. Claude must allow the site's origin for the connector, the website needs its `frame-ancestors` header set, and the developer has to declare the origin. That declaration goes in `frameDomains`. A declared origin that Claude has not allowed for the connector does not load, so declaring it is only part of the setup for an embedded site.